**Is an empty struct really a valid tool definition?**

*Reviewing a Go pull request that calls the Claude API. It declares bash as `&anthropic.ToolBash20250124Param{}`. I assumed the name and type had to be filled in, or they'd go out blank. Should I flag it?*

Leave it as written. In the Anthropic Go SDK, Anthropic-defined tools are structs whose names carry a version suffix and end in `Param`. Their `Name` and `Type` fields use `constant.*` types, and the zero value of those types marshals to the correct JSON, so an empty `{}` literal works.

```go
Tools: []anthropic.ToolUnionParam{
    {OfBashTool20250124: &anthropic.ToolBash20250124Param{}},
},
```

The tool-search params, `ToolSearchToolRegex20251119Param` and `ToolSearchToolBm25_20251119Param`, are the exception. Their `Type` is a string enum that you must set yourself.